**An attendance report after a Zoom meeting ends**

An attendance summary for a finished Zoom meeting can list the meeting ID, topic, duration in minutes and total participant count, followed by each person's name, email, join time and leave time. When no leave time was recorded for someone, the expression `p.leave_time || state.end_time` substitutes the time the meeting ended. Once the report is produced, the in-memory record is removed:

```javascript
meetingState.delete(meetingId);
```

Both jobs are done by `processMeetingRecords`, a function in the "Meeting Details with Event Subscription" use case of the partner-built Zoom plugin in anthropics/knowledge-work-plugins.